A property management app has an agent that first charges a tenant's deposit and then books a locksmith. Both steps need a manager's confirmation. One morning the manager approves the locksmith first, and the booking starts while the charge is still pending. The developer had expected a first-in, first-out queue.

Claude Managed Agents (beta, header `managed-agents-2026-04-01`) makes no such promise with async tools, where the agent calls its tools from scripts. A call that you allow can start while an earlier call still waits for confirmation. A confirmation holds one call, and only code that needs that call's result has to wait for it.

The developer should therefore expect any order. An unanswered charge is no barrier to the booking once the manager allows the booking, so the app can't count on the earlier request to block the later one.